**Which file goes to the IdP and which to the gateway**

For the Claude apps gateway to authenticate to an identity provider (IdP) with a certificate, the gateway needs read access to two files, a private key and its certificate, while the IdP's app registration for the gateway receives only the certificate. A suitable pair, self-signed and good for one year, comes from `openssl`:

```bash
openssl req -x509 -newkey rsa:2048 -nodes -keyout idp-client.key -out idp-client.crt -days 365 -subj "/CN=claude-gateway"
```

Here `idp-client.crt` is the file to upload. The pair serves the `private_key_jwt` method, which needs Claude Code v2.1.284 or later on the gateway server.